**My MCP server is remote. Is converting its tools in Go the only route?**

*I've seen the pattern where a Go program connects to an MCP server and passes its tools to Claude. Ours is hosted remotely, so I'm wondering whether something else fits.*

For a remote MCP server that the Claude API can reach, look at the MCP Connector. The condition is that the API itself is able to reach the server.

The pattern you saw uses the Anthropic Go SDK's `mcp` package (`github.com/anthropics/anthropic-sdk-go/v2/mcp`). Your program opens an MCP session, converts each server tool with `mcp.NewBetaTool(mcpTool, session)`, passes the results to the beta tool runner that automates the tool use loop, and keeps the session open until the runner is done. The MCP Connector is the alternative to that conversion when the server is remote and reachable by the API.